Reaching the Verification Portal takes a secret link that must be opened within an hour. A company applying to offer Enterprise Frontier Safeguards (EFS) to its end customers on Amazon Bedrock builds the link from this template:

```text
https://portal.anthropic.com/partner-login/aws#applicationToken=<application token>
```

The placeholder is replaced by the `applicationToken` field, which comes back in the response to the command that starts the platform application:

```bash
aws bedrock start-trusted-access-program-account-application \
  --program-identifier anthropic-efs-platform \
  --region us-east-1
```